`tokenClient.fetchVideoToken(sessionName:userName:)` is the first call in the iOS join example for the Zoom Video SDK in the Zoom plugin for Claude. It is awaited, can throw, and takes the session name and the user name. Its result is stored in `token`, which the example later passes as the third argument when joining the session.

```swift
let token = try await tokenClient.fetchVideoToken(sessionName: sessionName, userName: userName)
```

```swift
try videoSDK.joinSession(
  sessionName: sessionName,
  userName: userName,
  token: token
)
```